Adeel Khan, founder of the Claude-powered K-12 platform MagicSchool, believes that AI can help solve the "intractable problem" of teacher burnout. In Anthropic's case study he envisions a shift from traditional standardized experiences to project-based learning, in which students build a portfolio of real-world achievements in school. His team is building for a future where students can use AI to explore complex topics, create ambitious projects and even produce professional-quality work while still in school.